**Controlling MCP servers across an organization**

An organization may need to decide centrally which MCP servers people can connect to from Claude Code. Restricting servers is the job of `allowedMcpServers` and `deniedMcpServers`. When every user should receive certain servers, the setting is `managedMcpServers`. For a fixed set of servers, the organization deploys `managed-mcp.json`. Together these controls are called Managed MCP configuration.